# Worked Example: Web Fetch and a Client Tool in One Turn

An application built on the Claude Messages API offers two tools: web fetch, and a client tool of its own that looks up internal product notes. A client tool runs in the application, which returns its output in a `tool_result` block. Web fetch is a server tool, which the API runs. The user writes: "Compare the PDF at https://example.com/spec.pdf with our product notes."

**Stage 1: Claude chooses its tools.** Claude decides whether to fetch from the prompt and the URLs on hand. Suppose that it calls web fetch for the PDF and the notes tool in the same group of parallel tool calls.

**Stage 2: the API pauses.** Ordinarily a fetch completes within the request. A mixed group is the exception: the response comes back with `stop_reason: "tool_use"`, and the fetch has not yet run.

**Stage 3: the application answers its own call.** It runs the notes lookup and sends the client `tool_result` block. It sends nothing for web fetch.

**Stage 4: the deferred fetch runs.** Once the client result arrives, the API retrieves the document. Because this is a PDF, the content is returned as base64-encoded data and handled like a PDF attached directly to the request. An ordinary webpage would have been retrieved as full text.

**Stage 5: Claude responds.** It analyzes the fetched document alongside the notes and writes the comparison, with citations as an option.

If the application capped fetches per turn with `max_uses`, one condition matters: under Resumable Messages (beta), a turn that is resumed with a resumption token can go past that cap.